A fallback model on Claude Platform is a model that takes over a request after the first model has refused it. The reference page Fallback models answers two questions about this handover. It lists which models can take over a refused request, and it explains what to change in the request when one of them does. The page is part of the refusals and fallback reference, alongside Refusal responses and Refusal categories.